One Security posture activity comes back on many runs when each run re-reads a look-back window of the Compliance API Activity Feed, so a SIEM (security information and event management) integration has to recognize repeats. It does so by remembering what it stored, and it must not forget too soon. The reference point is the most recent recorded start time of a daily 15-day re-read that completed, and only an entry stored more than 16 days before that point can be removed. The key for this mandatory deduplication is the activity's `id` field.